A developer at a logistics startup runs an agent that migrates hundreds of config files over several hours. She worried that the conversation would outgrow what Claude can hold, so she started writing code to trim old messages herself.

The Claude Agent SDK already handles this through automatic compaction. When the conversation approaches the auto-compact window, the SDK summarizes older history to free space and keeps the most recent exchanges and key decisions intact.

She can see when it happens by watching the message stream for a message with `type: "system"` and `subtype: "compact_boundary"`. In Python it arrives as a `SystemMessage`. In TypeScript it has its own type, `SDKCompactBoundaryMessage`. Logging that message shows her the point in the run where older history became a summary.